Priya looks after the Macs at a small architecture firm. Every new hire gets the same note from her: "Please only point Claude at the Drawings and Proposals folders." People forget, and she wants the app itself to hold the list.

The firm runs Claude Desktop on 3P (third-party), and its managed configuration has a key for this: `allowedWorkspaceFolders`, shown in the app as "Allowed workspace folders". It is an array of objects, available since version 1.2581.0, that names the folders Claude can use.

```json
{
  "allowedWorkspaceFolders": [
    { "path": "~/Drawings" },
    { "path": "~/Proposals" }
  ]
}
```

Claude can read and write in each listed folder unless the entry's `mode` is `ro`. Leaving the key unset allows all folders, while an empty list allows none. Priya should also know that shell commands in Code, the coding part of the app, are only partly limited by the list.